**Sending a conclusion on a review case**

Once a review case in the Claude platform's beta Compliance API is closed, there is no way to reopen it, and answering a case is an act that closes it. A caller who has reached a conclusion on the flagged messages that Anthropic sent delivers it with a POST request to the case's `respond` path. That endpoint is called Respond to Review Case.

```
POST /v1/compliance/review/cases/{case_id}/respond
```